An API error awaits any Claude API request whose model string is wrong, and wrong strings often come from guessing. Someone might see how one Claude model is named and build another name by analogy, with no check that the result exists. The safe practice is to copy exact model IDs, never to construct them, and to prefer a model's alias wherever one is available. For example, Claude Opus 4.8 is addressed by the alias `claude-opus-4-8`, written exactly that way.